Two postdocs in the same lab both plan to use Claude to run slide predictions, and one of them also has an affiliation with a second institute. He wonders whose account a job will belong to once he connects, and whether a single connection could cover both of them or both of his institutions.

The Strand AI connector for Claude, which predicts spatial proteomics from H&E histology slides, authenticates with OAuth. OAuth binds each connection to one Strand AI user and one organization. A connection therefore represents exactly one person within exactly one organization. His labmate's connection would be tied to her own Strand AI user, and any connection he makes is tied to a single organization rather than spanning both of his affiliations.